**404 on `claude-sonnet-4-5-20250929`**

*Claude API, Messages API, getting `not_found_error` for this model. It used to work. What happened?*

Claude Sonnet 4.5 has been retired. Anthropic deprecated `claude-sonnet-4-5-20250929` on September 30, 2026, notifying developers who used it, and retired it on Anthropic-operated platforms on November 30, 2026. The Claude API is one of those platforms, and a 404 `not_found_error` is what its Messages API returns for a retired model.

The recommended replacement is Claude Sonnet 5.6, model ID `claude-sonnet-5-6`. Point your requests at that ID and follow the Claude Sonnet 5.6 migration guide, which covers the move from Claude Sonnet 4.5.